**Q: Writing an Anthropic federation rule for v2.0 Entra tokens. Besides the audience, should I match `oid`, `azp`, or `tid`?**

For Workload Identity Federation between Microsoft Entra ID and the Claude API, choose by what you want to authorize.

Match `oid`, the managed identity's object ID, to authorize one specific managed identity. This is the default choice.

Match `azp`, the calling identity's client ID, to authorize every workload that shares one app registration. A managed identity's `azp` is unique to that identity, so in that case it is equivalent to `oid`.

Match `tid`, your tenant ID, when you want defense in depth. The issuer URL already pins the tenant, so `tid` adds a second check on the same thing.